Streaming on the Claude API sends a response's output as it is produced. For user-facing requests it is a latency lever: the reader can start at the first visible output instead of the last. Its benefit is measured as the time until the user first sees anything. One limit applies when the model thinks before it answers, since a streamed response can then open with seconds of nothing to read.